Who accepted a given risk, at what time, and for how long? A security team can answer that for claude.ai Security posture, the page that checks Claude settings against Anthropic's recommendations, from the events that record changes on it. The same events can trigger alerts on risky changes or be mapped to OCSF, the Open Cybersecurity Schema Framework. They arrive through the Compliance API's Activity Feed, which means a SIEM (security information and event management) pipeline consuming the full feed is receiving them already.